An engineer is writing a helper for the Anthropic C# SDK that takes what the Claude API returned and sends it back as part of the next request. He copies each typed property into a fresh object, then compares the outgoing JSON with the original and finds a field missing.

The CLAUDE.md contributor guide in anthropics/anthropic-sdk-csharp describes this mistake as losing wire data on the way back to the API. The SDK's models are raw-JSON-backed, meaning each one is built on its underlying JSON, as the members `RawData` and `FromRawUnchecked` reflect. Rebuilding a model from its typed properties drops fields such as `caller`.

His fix is to carry the raw data across into the new request whenever he relays API output, instead of reconstructing it property by property.